**Good news, I think: our exposed key has zero `compliance_api_accessed` entries in the Activity Feed. Can I report that nobody used it?**

No, an empty search doesn't support that conclusion. Certain Claude Compliance API calls write nothing to the Activity Feed, and that includes calls that succeed. A key could have been used without producing a `compliance_api_accessed` activity.

What you can accurately report is that no such activity was found for the key. Carry on with the leak response regardless: delete the Compliance Access Key or Admin API key immediately if you haven't, and rotate any downstream credentials within its reach. With an Admin API key, remember that its Admin API calls show up under other activity types, with `actor.type` set to `admin_api_key_actor`.